**Q: We've kept our Claude Agent SDK conversations on a mounted `/data` folder since we copied the Claude Cookbook's Python hosting example. Next month we spread the agent over several machines. Can we keep doing that?**

Plan to add something. A session is one conversation: the prompt history, tool calls and results that the SDK writes to disk so it can be resumed later. A `/data` volume mount is fine for keeping sessions on a single host, and it is fine on Modal. For multi-host production, use a `SessionStore` adapter, which mirrors transcripts to shared storage such as S3, Postgres or Redis. Keep in mind that `SessionStore` is a mirror: the local disk write always happens first, and a failed mirror write emits `mirror_error` without interrupting the agent.